# True or false: four assumptions about the Claude Tag API

Test these claims against the Claude Tag API, which manages Claude Tag in Slack and is in beta for Claude Enterprise organizations only.

**"An empty page of channels means the list is finished."** False. A channel page may contain fewer items than the `limit` page size, or zero items, while still carrying a `next_page` cursor. The end is reached only when the cursor is null.

**"To find one channel, I have to page through the whole workspace."** False. Put Slack's own channel ID in the `slack_channel_id` query parameter of the channel list request, and the request becomes a single-channel lookup. No paging happens: the cursor and any valid limit are ignored, and the response has no cursor.

**"A second API key doubles my throughput."** False. Rate limits belong to the organization, and every one of its keys draws on the same two budgets. Reads, meaning all `GET` requests, get a burst of 120 and refill at 2 per second. Changes, meaning all `POST` and `DELETE` requests, get a burst of 60 and refill at 1 per second. Reaching either limit produces `429 Too Many Requests`. These budgets are separate from the organization's other Admin API limits.

**"A request that changes nothing writes nothing."** True, with one exception. A request that sends the secret of a credential held by a Claude Tag Bundle always moves that credential's `updated_at`. In Java and PHP the field is `updatedAt`; in C# and Go it's `UpdatedAt`. A new timestamp on a credential therefore doesn't prove that any value is different.